**Batch actions in the `computer_toolset_20260801` agent loop**

`computer_toolset_20260801`, Claude's computer use toolset, often produces several `tool_use` blocks in one turn, which is called a batch action. Your agent loop must iterate over every block in the response, not just the first. Run the blocks sequentially and stop at the first failure. Each remaining block still gets an answer, using this halt text:

```
Not executed: an earlier computer action in this turn failed.
```